**We'd love to re-check every third-party plugin in our marketplace once a night, not only the ones somebody edited. Does scan-plugins have a way to do that?**

It does, through the `scan-all-external` input. By default that input is `false`, and the scan-plugins action from anthropics/claude-plugins-community targets only the external marketplace entries that changed compared with `base-ref`, its comparison reference. Setting it to true switches to what the README calls "nightly full-sweep mode", in which all external entries are scanned:

```yaml
with:
  scan-all-external: true
```

Each entry is then fetched at its pinned SHA and reviewed like any other target.